**Q: Windows, Claude Code on Bedrock. PowerShell startup changed in 2.1.346? How do I switch it off?**

It did change. On Windows, Claude Code 2.1.346 improved how soon PowerShell commands start. The improvement applies on Bedrock, Vertex and Foundry, and it also applies when telemetry is off, so your Bedrock setup is covered.

To turn the improvement off, set this variable:

```
CLAUDE_CODE_DISABLE_SHELL_HEAD_START=1
```

The changelog lists this item under Windows and for PowerShell commands, with `CLAUDE_CODE_DISABLE_SHELL_HEAD_START=1` as the way to opt out.